**Which models support `fallbacks`?**

*Need the list before I pick a model.*

Server-side fallback, the beta Messages API feature that retries a refused request on another model, supports ten models:

| Model | ID |
| --- | --- |
| Claude Fable 5.2 | `claude-fable-5-2` |
| Claude Mythos 5.2 | `claude-mythos-5-2` |
| Claude Fable 5.1 | `claude-fable-5-1` |
| Claude Mythos 5.1 | `claude-mythos-5-1` |
| Claude Fable 5 | `claude-fable-5` |
| Claude Opus 5.6 | `claude-opus-5-6` |
| Claude Opus 5.5 | `claude-opus-5-5` |
| Claude Opus 5 | `claude-opus-5` |
| Claude Sonnet 5.6 | `claude-sonnet-5-6` |
| Claude Sonnet 5.5 | `claude-sonnet-5-5` |

The list holds on both the Claude API and Claude Models on Google Cloud (Anthropic managed). If your model is absent, use client-side fallback, in which the SDK does the retry.